Removing things from an Orshot workspace is covered by delete tools for templates (`orshot_delete_template`), template folders, workflows, dynamic URLs and five brand asset types: audio, colors, fonts, images and videos. Social posts have `orshot_discard_social_post`. Uploads have four tools, namely `orshot_create_upload_url`, `orshot_confirm_upload`, `orshot_create_image_upload_url` and `orshot_confirm_image_upload`. Brand colors can be added with `orshot_add_brand_color`, and `orshot_auth_status` is the account tool. Claude gets all of these through the Orshot connector in the Claude marketplace.